To speed up a flight-delay study, an aviation researcher's agent splits one memory-hungry script into eight smaller ones. The memory error comes back anyway, and it appears on some afternoons but not others.

Splitting doesn't give each piece its own allowance. In Claude Managed Agents with async tools (beta, header `managed-agents-2026-04-01`), the server limits the memory that a thread's open scripts use together. Three things count toward it: each script, that script's data, and its open calls. Eight scripts open at once are measured as one total.

The limit can also be lower while other threads or sessions use a lot of memory, so a job that fit yesterday may not fit today. Past the limit, the server ends one or more scripts and the agent gets an error. Keeping fewer scripts, less data, and fewer calls open at once reduces the total.